How Claude participates in a given Slack channel is a value that the channel alone stores in the beta Claude Tag API; no other settings level holds one. The four listed variants are `BetaClaudeTagReplyModeAutomatic`, `BetaClaudeTagReplyModeMentionOnly`, `BetaClaudeTagReplyModeAlwaysAwake` and `BetaClaudeTagReplyModeThread`, and the set may grow because additional types can be introduced. Together they make up the type named `BetaClaudeTagReplyMode`.